"Building with Claude on Google Cloud," a May 6, 2026 session at Anthropic's developer conference Code w/ Claude 2026 San Francisco, was billed as "A live build from zero to deployed in thirty minutes." The announced project was a feedback app that would span five roles and the full software lifecycle. According to the session description, attendees could test the finished app when the session ended.